`MailboxSettings.Read` became an accepted value for the `scope` field of the built-in Microsoft 365 connector in Claude Desktop v1.15962.0, released on 2026-06-25. The release notes listed this update among the changes for third-party (3P) deployments. From that version, a configuration of the connector could include this scope in its `scope` field.